New York's Medicaid guidance, indexed at https://www.health.ny.gov/guidance/ohip/medicaid/index.htm, is the first row of the state Medicaid policy checklist in the fraud-detection skill of Anthropic's anthropics/healthcare repository. The checklist puts the material at about 60 PDFs and roughly 2,500 pages. It also notes that requests made with curl, the command-line download tool, come back with HTTP 403 (forbidden) errors.